**`client.beta.organization.external_storage.create` (Python)**

`client.beta.organization.external_storage.create` is the Python SDK method, in the `beta` namespace, that registers a customer's Amazon S3 bucket for Enterprise Frontier Safeguards (EFS) on Claude Platform. The call below passes `display_name`, the customer's `user_profile_id`, and a `provider_config` of type `aws`. The returned object exposes `id` and `status.type`.

```python
client = anthropic.Anthropic()

storage = client.beta.organization.external_storage.create(
    display_name="Example Co retention",
    user_profile_id="uprof_011CZkZCu8hGbp5mYRQgUmz9",
    provider_config={
        "type": "aws",
        "account_id": "444455556666",
        "bucket_name": "exampleco-claude-retention",
        "region": "us-east-1",
    },
)

print(f"id: {storage.id}")
print(f"status: {storage.status.type}")
```